**Surely the analytics API would throw a 400 if I mistyped a model name in a filter? I'm relying on that in an alerting job.**

It won't. In Anthropic's Usage and Cost Analytics API (beta), a misspelled `models[]` value matches nothing and returns no error, and an unknown ID behaves the same way. On Claude Enterprise organizations, filtering on `api_key_id`, `workspace_id` or `service_tier` also matches nothing.

There's a second silent case. If no data has landed yet for any part of your range, `data` is empty and `data_refreshed_at` is `null`. Your job shouldn't treat an empty `data` array as zero spend until it has checked that `data_refreshed_at` isn't `null` and that the filter values are spelled correctly and supported for your organization type.